**Q: How do I keep an MCP server's tool list fixed across turns of a Claude conversation?**

Send beta `mcp-client-2026-09-15` instead of `mcp-client-2025-11-20`, and send it on every request. Then pass each assistant message back unchanged, including its `mcp_tool_listing` blocks. If your code filters assistant content before storing it, make sure those blocks survive. Code that reads `content[0]` must skip `mcp_tool_listing` blocks, so check the block type before assuming the first one holds the reply.

Pinning matters for the MCP connector on Claude Opus 5.6, Claude Sonnet 5.6, Claude Fable 5.2 and Claude Mythos 5.2, where a change to the remote server's tools counts as a history edit and the next request can return a 400. The pinning beta is on the Claude API and Claude Models on Google Cloud (Anthropic managed).